**Fable is grayed out in my Claude Code `/model` list. What does that mean?**

*A friend at another company doesn't see the row at all. Both of us use the Anthropic API.*

Those are two different situations. On the Anthropic API, a Fable model shows up in the `/model` picker unless `availableModels` or organization model restrictions exclude it, which would explain your friend's missing row. A grayed-out row means your organization can't use Fable at all. Zero data retention is one example of a condition that causes this. In that case Claude Code leaves the row in the picker and adds a note giving the reason, so read that note to learn what applies to you.